**Memo to a finance partner: what a Claude Managed Agents session budget guarantees**

You asked whether the dollar figure our engineers attach to an agent run is the most we can be charged for it. Mostly it is, with a few qualifications.

In Claude Managed Agents, one stateful run of an agent is called a session. When engineers create a session they may attach a budget, an optional hard ceiling on spend. As the session works, the platform keeps a running total of what it consumes at public list rates, called the list cost, and it issues no new model requests once that total reaches the ceiling.

Three things feed the total: model tokens, priced at the list price of whichever model served them; web searches, at $10 per 1,000; and the time the session spends running, at $0.08/hour. Our contract plays no part in this sum. If we have negotiated discounts, the session still stops when the list-price total gets to the cap, and the invoice may show less.

The total can also finish somewhat above the cap. The check happens before each model request, and a request that was allowed to start runs to completion even if it carries the total over the line. The overshoot is at most one model request for each running thread. Sessions that use async tools can go further over, because scripts and calls still open at the cap can continue. Read the budget as a limit on new work and leave room for that in forecasts.

When you review configurations, read the amounts as cents. `max_list_cost.amount` is an integer string in minor units, so `"500"` means $5 and `"50"` means fifty cents. Strings are used so that float rounding never applies. The only currency supported is `USD`.